A freelance copywriter wants Claude to pull tutorials from Anthropic's free learning site into his desktop chats. He opened Customize → Connectors, chose Discover, and scrolled through the whole directory without finding an entry for it.

He doesn't have to wait for a listing. When the Claude Academy connector is not in the directory yet, Claude on the web and desktop can take it as a custom connector. He supplies two values:

- Name: `Claude Academy`
- URL: `https://academy.claude.com/mcp`

The connector has no sign-in. Afterward he should open a chat's tools menu and check that Claude Academy is enabled. Someone on a Team or Enterprise plan may first need an organization owner or admin to enable the connector for the organization.